The president of a family-run factory notices that employees use their AI assistant much like a search box, asking for a definition or a figure and then closing it. He wants to know what would get more out of it.

TAMKO Building Products CEO David Humphreys addressed this at the end of his advice to other CEOs, given in an interview with Anthropic. He named three things to do: train people, build their trust, and teach Claude the specifics of your business. His reasoning was that this is when Claude "stops being a lookup tool and starts telling you how to run." The view is his own, drawn from experience at the roofing shingle maker, where he called letting AI tell you what to do "the bigger shift" in habits.